Error `-32602` (Invalid params) is the code that MCP's `resources/read` gives for an unknown resource, and the Model Context Protocol Skills Extension (SEP-2640, Final, created 2026-04-23) reuses it for directory listing. Asking to list a file such as `skill://pdf-processing/templates/invoice.md`, which exists but is not of type `inode/directory`, MUST produce it. A URI that names nothing on the server MUST produce it as well. The method bound by this rule, applicable to directory resources only, is `resources/directory/read`.